Viktor administers the tools at a design agency. A vendor has updated the agency's Model Context Protocol (MCP) client so that it copes with servers that hang up mid-request, but several in-house servers have not been touched and still keep their connections open. He is considering holding back the client update until every server is upgraded.

SEP-1699, created on 2025-10-22, is the proposal that lets servers on the Streamable HTTP transport disconnect their server-sent events (SSE) streams at will. Its compatibility assessment for a new client talking to an old server is short: no changes and no backward incompatibility. As far as this proposal is concerned, Viktor can roll out the new client alongside the older servers. SEP-1699 is Final and historical, so later protocol changes must be checked in the current MCP specification and changelog.